`@Claude connect` is the Slack message that begins Claude Tag setup by producing a pairing code. An Owner in the Claude organization sends it:

```
@Claude connect
```

The Owner enters the code on the setup page at `claude.ai/admin-settings/claude-tag`, which pairs the Slack workspace with the Claude organization. The remaining steps are setting a monthly spend limit, adding Claude to channels, and launching. Claude Tag is available on Team and Enterprise plans, on Anthropic's first-party service.